**Q: The TRES Ledger Reconciliation export looks huge. Is Claude supposed to comb through every tab equally?**

A: It isn't. The Report Analysis Playbook in the `tres-report-analyzer` skill of the TRES Finance plugin for Claude Code describes Ledger Reconciliation (type code `RECONCILIATION_LEDGER`) as the most complex TRES Finance report, with 7 tabs and 57 columns. For that report it prescribes a top-down strategy: Claude starts from the Summary tab and drills down only where checks fail. The Summary tab shows whether the books reconcile overall, and deeper investigation of the detail tabs is reserved for the places where a check has come out wrong.